TLS 1.3 and the `secp384r1` curve are the two fixes for P-384 handshake failures with the Claude API, whose certificates are changing to P-384 keys. On a proxy or gateway, whichever fix is chosen belongs on the outgoing connections. Treat the change as an addition: leave the TLS versions and curves that are currently enabled in place, because switching them off can break connections.